**Tool use clearing and compaction: measured savings**

The Claude Cookbook's cost optimization guide, published August 9, 2026, tested two server-side Claude API beta features on a three-claim agent loop carrying a ledger tool result of roughly 135K tokens. Tool use clearing, which removes older tool results, cost $1.5722 at a 150K trigger and was 12% cheaper than unmanaged context. Server-side compaction, which summarizes older turns, cost $1.5114 at its default 150K trigger and was 16% cheaper. Each cut the context from about 150K tokens to about 15K.